Every time Kenji, a backend developer, splits work across several Claude sessions, he repeats the same setup: paste the coding conventions, point to the repository, attach the design notes. Afterward he hunts through sessions to find the files Claude wrote.

In the new version of Claude projects (beta, rolling out in stages), Claude divides a project's work into parallel threads, and that setup carries into them. Every thread starts with the project's instructions, so Kenji writes his conventions there once. Cloud threads start with more: the project's files, repositories, and memory in addition to the instructions. The instructions reach all threads, while the files, repositories, and memory are what cloud threads also receive.

For finding things later, the project has Context. Context collects both the files Kenji adds and the files Claude produces, so his design notes and Claude's output are gathered together.